A developer building a timeline tool for a research lab wrote one paging helper for both Claude events and Claude chats. It labels every next batch "older", and the label turns out wrong for chats.

In the Compliance API, activities, chats, and chat messages all use cursor pagination. A response returns the position markers `first_id` and `last_id`, and the next request passes one back as `before_id` or `after_id`. The sort orders differ, though: activities are newest first, while chats and chat messages are oldest first.

The cursor parameter sets only the page direction. The endpoint's sort order sets the time direction. On the Activity Feed, `after_id` therefore reaches older entries, and on chats it advances through a list that starts with the oldest. The helper can keep its cursor logic but should take its time label from each endpoint's order.